**Invalid `data` in `redacted_thinking` block (Claude Code)**

```text
API Error: 400 ... Invalid `data` in `redacted_thinking` block
```

This 400 comes from the Claude API when it can't accept a `redacted_thinking` block that an earlier turn in the conversation history carries. From v2.1.282, Claude Code handles the refusal on its own: it omits the conversation's earlier thinking from the request and tries one more time. The session therefore continues, and the error isn't displayed. Versions before v2.1.282 kept the refused block.